Users watching a dynamic workflow run in Claude Managed Agents (beta) expect a readable label for the current phase, yet the event marking a phase's start supplies only IDs. The labels were sent earlier: `workflow_run.created` lists the declared phases in `phases`, each with `id`, `name` and `description`. A client joins the two by ID and prints the raw ID if no entry matches, although at present a match always exists. The value to join on is `workflow_run_phase_id`, carried by `workflow_run.phase_started`.